**`ant beta:sessions connect`**

`ant beta:sessions connect $SESSION_ID`, available in `ant` 1.32.0 or later, follows a Claude Managed Agents run live in the user's own terminal. There the user can also send messages and answer tool confirmations. Adding `--web` opens the Console session viewer locally instead.

```bash
ant beta:sessions connect $SESSION_ID
```

The command needs an interactive terminal, so scripts keep using the event stream or status polling. The terminal must have the same API key exported, or an `ant auth login` into the key's workspace.